**`trustBootstrapLocalExec` in Claude Desktop**

`trustBootstrapLocalExec` is a boolean managed configuration key described as "Trust bootstrap-delivered local commands", where bootstrap refers to remote configuration delivered by a server. Claude Desktop added it in v1.25927.0 (2026-08-04) with the JSON shape below. Two days later, v1.26832.0 (2026-08-06) renamed the key to `trustBootstrapDelivery` and kept accepting the previous name.

```json
{
  "bootstrap": {
    "trustBootstrapLocalExec": "<boolean>"
  }
}
```